**I've always assumed scheduled jobs have to be polled for status. Is that true of Claude Managed Agents deployments, or can the platform push updates to me?**

The platform can push them. For scheduled deployments (Managed Agents, beta), webhooks deliver two groups of events. Deployment events report lifecycle changes, such as a deployment being paused, unpaused or archived. Deployment run events report the outcome of each scheduled run.

What happens inside a session is tracked separately. A successful run gives you a `session_id`, and you follow that session's lifecycle through session events, either on the event stream or by webhook. In practice, deployment run events tell you whether the trigger produced a session, and session events tell you how that session progresses.